Pagination code that looks for `next_page` will not find it when listing Claude models or message batches. Responses from the Models API, the Message Batches API, and several Admin API endpoints carry three other fields: `has_more`, `first_id`, and `last_id`. On the request side, these endpoints replace the `page` parameter that many other Claude API list endpoints accept with a pair of query parameters, `after_id` and `before_id`.